Ana is developing a Claude Code plugin in a subfolder of a larger repository and loads it with `--plugin-dir`. The plugin folder has its own `.claude/skills` directory, and she usually starts Claude Code from the repository root. After updating, those skills are missing from her sessions.

Claude Code 2.1.325 changed nested skill loading: `.claude/skills` folders inside `--plugin-dir` plugins no longer load when the session was started in a folder above them. The recommended approach is to start Claude Code in the plugin folder itself:

```bash
cd plugins/my-plugin
claude
```

Starting there puts the session in the folder that holds the `.claude/skills` directory instead of above it.